A cloud architect runs two AWS accounts, one for research and one for production, and each has its own retention rules. Both use Amazon Bedrock. She asks whether Claude Desktop would block a research conversation saved on an SSH server from being continued under the production account.

It wouldn't. When a user types `/resume` in an SSH session on a Linux or macOS host, Claude Desktop runs an Amazon Bedrock check on the saved session files. The check leaves out a session that holds a reply from another provider or was ever opened under a Claude sign-in. It can be trusted only as far as the session file that it reads, and it can't tell one AWS account or region from another. A session that began in the research account can therefore continue in the production account.